**`$.audio.play` rejects in my Claude Code mod (Desktop app Code tab, cloud session). How do I see why?**

Catch the error in your mod and pass `error.message` to `$.ui.log`, then fix the cause that the message names. One message has a specific remedy. If the text includes the following phrase, the clip itself is the problem:

```text
the app that shows this session can't play the clip
```

In that case, convert the clip to a PCM WAV file of at most 1 MiB. A rejected call is one of three things to check when `$.audio.play` is silent in a cloud session in the Desktop app's Code tab. The other two are whether sound is turned off at the speaker button in the session's title bar and whether the window has focus.